**Questions and answers: why the Gate receipts lead to mixed decisions**

*What is the Gate example?*
"Gate, expense approver" belongs to the cookbooks for Claude Managed Agents, Anthropic's hosted runtime for stateful, tool-using agents. An agent classifies twelve sample expense receipts against a sample policy.

*How were the twelve receipts designed?*
They were designed to hit every branch of the policy. The set covers these cases:

| Case | How many |
|---|---|
| Should auto-approve cleanly | a handful |
| No receipt image where the policy demands one | one |
| In the manager-approval band | a couple |
| Over the threshold | two |
| Travel charge | one |
| Deliberately ambiguous category | one |

*Does the amount matter for the travel charge?*
It does not. The travel charge always escalates regardless of amount.

*Which tools does the agent use on these cases?*
It has two custom tools. `escalate()` is for anything ambiguous, and `decide()` is for receipts that are clearly an approval or clearly a rejection.

*What should the final results look like?*
According to the example's README, a healthy run ends with `approve`, `reject` and `escalated` decisions mixed together, and never with every receipt given the same kind of decision. The design of the data fits that expectation. Some receipts should auto-approve and the travel charge always escalates, so a uniform result would mean that at least one of those cases was handled differently from how it was designed.